To save time, Kwame, an IT admin, let Claude's AWS connection cover `*.amazonaws.com`. Now Claude can't fetch from `ip-ranges.amazonaws.com` for a firewall task, and the error oddly complains that the hostname has no region.

The wildcard is the cause. In Claude Tag's federated agent access, Agent Proxy signs AWS requests with the connected role's credentials. Three public AWS pages take no AWS credential and can't be signed: `awscli.amazonaws.com`, `ip-ranges.amazonaws.com`, and `checkip.amazonaws.com`. Requests to them fail when the connection's **Allowed hosts** cover them, as `*.amazonaws.com` does, and the reason text can say that the hostname has no region.

Kwame opens the connection's **Edit connection** dialog and narrows **Allowed hosts** to the service hosts Claude needs. That change takes an organization Owner or an admin with full Claude Tag management permission. If Claude then says that the page's host isn't allowed, he adds it as an allowed domain.